**Which API keys Claude Code uses during a sign-in to the organization**

For a signed-in developer, an API key on the computer usually sits idle. Requests travel to the Enterprise Admin Console's connection whenever Claude Code uses it, without the key. When Claude Code isn't using that connection, the kind of key matters: one paired with an address set on the computer keeps working, while one for the Anthropic API remains unused. These rules cover computers that follow the console through the managed setting `allowedAdminConsoleOrgUUIDs`.